Thinking on Claude Opus 5.5 (`claude-opus-5-5`) is adaptive and always on. Adaptive means that the model decides for itself how much to think. Always on means that a developer cannot turn thinking off for this model. What remains adjustable is depth, which the effort parameter controls. A developer uses effort to steer Claude Opus 5.5 toward deeper or shallower thinking, and its default value on the Claude API is `medium`.